A travel agency's bot fills in supplier booking screens by mouse and keyboard. Its loop was written for `computer_20251124`: it runs the first tool call in each turn and looks in `input.action` to learn what to do. The developer has declared `computer_toolset_20260801`, the computer use toolset for Claude Opus 5.6, and now the loop skips steps.

Three changes bring it in line. First, the loop must process every `tool_use` block in a turn, since Claude Opus 5.6 can send several actions at once. Second, the action comes from each block's `name` (`Name` in C# and Go) and is no longer read from `input.action`. Third, each result echoes the `toolset_name` of the block it answers. That field is `toolsetName` in Java and PHP, and `ToolsetName` in C# and Go.

A turn holding three `tool_use` blocks therefore means three actions, each with a matching result carrying its block's `toolset_name`.